A member's "Instructions for Claude" text from personal settings arrives in the field `conversation_preferences`, while the "Global instructions" they wrote for Cowork, Claude's desktop agent, arrive in `cowork_global_instructions`. The Claude Compliance API's beta endpoint `GET /v1/compliance/organizations/{org_uuid}/user_preferences` trims whitespace from the start and end of each. A `null` has three possible causes: unset text, cleared text, or withholding after a domain claim or account move.

```json
{
  "conversation_preferences": "Always answer in British English.",
  "cowork_global_instructions": "Prefer short status updates."
}
```